Making a slide deck or a design from a local Code session became possible in third-party (3P) deployments of Claude Desktop on 2026-12-24, with v20.3155.1. The first save waits for the person's approval, while small edits to an item that Claude saved earlier in that session go through without a second one. The organization needs `artifactsEnabled` on, plus at least one of `artifactsDesignEnabled` and `artifactsSlidesEnabled`. The commands to type are `/slides` and `/design`.